**I changed `RoleDigest` in the CloudFormation command. Do I just rerun the original?**

Check first. Editing the **Connect storage** command for Enterprise Frontier Safeguards (EFS, in beta) customer-owned storage can leave the external ID or role names wrong, which fails **Test setup**.

After a `RoleDigest` change with CloudFormation, or when your stack's name differs from the dialog's, open the stack that deployed successfully. **Created time** on **Stack info** and `BucketName` on **Outputs** decide the next step. For example, an older stack that shows this bucket means that you changed another bucket's stack: run nothing more and contact your Anthropic account team at once.

Rerunning the dialog's command is the fix for a changed organization ID. If Terraform then stops over that change, its message says what to add.